**Small keybinding contexts in Claude Code**

Claude Code groups its keyboard shortcuts by context, a name for the part of the interface in which a binding applies. You customize them in `~/.claude/keybindings.json`, which `/keybindings` creates or opens. Several contexts hold only a few actions.

The `Task` context is active while a task is running in the foreground. Its single action, `task:background`, sends the current task to the background. Ctrl+B triggers it by default, and so does the chord Ctrl+X Ctrl+B, which is two keystrokes pressed in sequence.

`ThemePicker` covers the theme picker dialog and has two actions. Ctrl+T runs `theme:toggleSyntaxHighlighting`, which switches syntax highlighting on or off. Ctrl+E runs `theme:editCustom`, which edits whichever custom theme is highlighted.

While the help menu is visible, the `Help` context applies. Escape is bound there to `help:dismiss`, which closes the menu.

Tabbed dialogs use the `Tabs` context. Tab or Right runs `tabs:next`, and Shift+Tab or Left runs `tabs:previous`. These actions change tabs while the tab row has focus. Some dialogs, `/help` and `/sandbox` among them, also accept the tab-switching keys from inside a tab's content.

The `Attachments` context handles navigation among image attachments in select dialogs:

| Action | Default keys | Effect |
| :- | :- | :- |
| `attachments:next` | Right | Moves to the next attachment |
| `attachments:previous` | Left | Moves to the previous attachment |
| `attachments:remove` | Backspace, Delete | Removes the selected attachment |
| `attachments:exit` | Down, Escape | Leaves attachment navigation |